Every Friday, an operations analyst at a logistics firm asks three admins in chat whether anyone pulled company data out of Claude that week. The answers are patchy, and nobody remembers whether a finished file was actually opened.

He can replace the chat round with a query to the Compliance API activity feed, which follows an organization data export through three activity types:

- `org_data_export_started`: the export began.
- `org_data_export_completed`: the export finished.
- `org_data_export_accessed`: the export file was accessed or downloaded.

One request can filter for all three:

```
GET /v1/compliance/activities?activity_types[]=org_data_export_started&activity_types[]=org_data_export_completed&activity_types[]=org_data_export_accessed
```

Results are paginated, and a page can hold fewer than `limit` activities while `has_more` is `true`, so his script should keep fetching pages until `has_more` is `false`.